A fleet-telematics company has Claude integrations in several languages, and an engineer auditing lockfiles needs a rule for which services send the newest API version without being told to.

The dividing line is the set of Claude client SDK releases from October 21, 2026. API version `2026-10-21` came out that day, and these releases began sending it by default:

| Client | Version |
|---|---|
| Java SDK | 3.0.0 |
| C# SDK | 13.0.0 |
| Python SDK | 2.0.0 |
| Go SDK | 2.0.0 |
| Ruby SDK | 2.0.0 |
| TypeScript SDK | 1.0.0 |
| PHP SDK | 1.0.0 |
| `ant` CLI | 2.0.0 |

A service moving to one of these versions needs two reviews. One covers the API version change, described in "Migrating to API version 2026-10-21". The other covers the SDK or CLI itself, because these releases also contained breaking changes that don't depend on the API version.